Application span outside, SDK span in the middle, Claude API span innermost: an OpenTelemetry trace takes this shape when the Anthropic SDK is called from within one of the application's own spans. A span is one timed operation in the trace. Go code gets the nesting in three moves. It begins a span, defers its end, and uses the context that comes back for the SDK call. The first move goes through `otel.Tracer` and its `Start` method:

```go
ctx, span := otel.Tracer("my-service").Start(ctx, "summarize_issues")
defer span.End()
// ... pass this ctx to the SDK call ...
```